The CA's Secret is the Kubernetes Secret for your own certificate authority (CA) when you use one with the Claude Enterprise MCP tunnel stack. On Argo CD, keep this Secret out of the Application's manifests. If it is included there, a prune or a cascading delete could remove it. It is separate from the Secret in which the setup component stores certificates.